**Which rules from an embedding host survive in Claude Code**

A host that embeds Claude Code can supply parent settings, but a `!` rule in them never carves paths out of the organization's managed rules, regardless of the key described here. Most of the host's restrictions stay in force: `deny` and `ask` rules remain, other than `Read` and `Edit` rules with a pattern beginning in `!`. What the host tries to grant is discarded, namely `allow` rules and `additionalDirectories`. This handling, which counts parent settings within the managed tier, goes with the managed key `allowManagedPermissionRulesOnly`.